**`.jsonl` output: an example line**

Claude's Message Batches API returns results as `.jsonl`, a format in which every line is a valid JSON object. Each line describes a single request and holds that request's `custom_id` and its `result`. The results use the API version of the request that created the batch. A line for a successful `claude-opus-5-6` request looks like this:

```jsonl
{"custom_id":"my-first-request","result":{"type":"succeeded","message":{"id":"msg_01FqfsLoHwgeFbguDgpz48m7","type":"message","role":"assistant","model":"claude-opus-5-6","content":[{"type":"text","text":"Hello! How can I assist you today? Feel free to ask me any questions or let me know if there's anything you'd like to chat about."}],"stop_reason":"end_turn","stop_sequence":null,"usage":{"input_tokens":10,"output_tokens":34}}}}
```